An agency builds campaign-copy generators, and its three product teams each have their own Claude Platform workspace. The platform engineer who supports all three signs in again through the browser whenever a different team asks for help, replacing the previous login each time.

Named profiles in the `ant` CLI remove that routine. An interactive login token is bound to one organization and at most one workspace, so multi-workspace work calls for one profile per workspace. A profile is a saved set of settings and tokens, and `ant auth login --profile <name>` creates it when it doesn't exist yet:

```sh
ant auth login --profile email-team
ant auth login --profile social-team
ant auth login --profile print-team
```

Each login offers an organization and workspace picker in the browser. A login that names a profile also makes it the active one, so `print-team` is active afterwards until `ant profile activate <name>` switches it.